The wage-hour-qa skill, part of the employment-legal plugin in Anthropic's anthropics/claude-for-legal repository, describes PTO (paid time off) payout requirements as jurisdiction-specific. By its account, some jurisdictions require payout, some leave it to policy, and some depend on accrual-plan design. For the question "Do we have to pay out accrued PTO?", the skill sends Claude to research the applicable state rule and any carve-out for accrual-cap or use-it-or-lose-it policies.